**Q: In `skill://acme/billing/refunds/SKILL.md`, `acme` sits where a hostname goes. So my MCP client should resolve it and connect there, yes?**

No. Under SEP-2640, the Model Context Protocol (MCP) Skills Extension proposal (created 2026-04-23, Final), clients MUST NOT attempt DNS or network resolution of that segment.

Your reading of the syntax is correct: per RFC 3986, the first segment of the skill path does occupy the URI's authority component. That position has no special meaning in this convention, though. In your example, `acme` is simply the start of the organizational prefix `acme/billing`, which the server chose, and `refunds` is the skill's name. In `skill://git-workflow/SKILL.md`, the authority position holds the skill name itself. Each of these URIs identifies an MCP resource on the server that serves the skill.